# Schema notes: storing Claude Models API data in an internal table

Our platform team keeps a table of Claude models, filled from the List Models endpoint (`models/list`) of the Models API, which reports token limits and capabilities for every available model. This Python function turns one entry, parsed to a dict, into a row:

```python
def to_row(entry):
    tools = entry["capabilities"]["server_tools"]
    return {
        "id": entry["id"],
        "line": entry["line"],  # may be None
        "max_input_tokens": entry["max_input_tokens"],
        "max_tokens": entry["max_tokens"],
        "web_search": tools["web_search"]["supported"],
        "code_execution_tool": tools["code_execution"]["supported"],
        "capabilities": entry["capabilities"],
    }
```

**`line` is nullable free text.** An enum would break, because Anthropic might add more lines, and the value is `null` for a model that belongs to none. We copy it as given and never derive it from `id`. Claude Opus 4.5 and Claude Opus 4.6 both arrive with `opus`, which is all that grouping needs.

**Two tool columns instead of one.** `server_tools.supported` is `true` when either web search or code execution is accepted, so it can't say which. Each per-tool flag means that at least one version of the tool is accepted. There is no web fetch column, since `server_tools` doesn't cover it.

**The full `capabilities` object is kept.** Consumers may also need `thinking.types.disabled`, `thinking.types.between_tools`, the top-level `code_execution` and `async_tools`.

**Columns describe the model, not the request.** A `true` for a thinking type, server tool or async tools is no promise of success. An effort level that the model disallows with a thinking setting, an administrator disabling web search, or HIPAA readiness (for async tools) can each cause a failure that this table doesn't predict.